After halting a misbehaving session, a platform operator notices that one sandbox was removed entirely while the others were only shut down. That sandbox was in the Error state, and the openshell-policy reference in anthropics/claude-quickstarts deletes such a sandbox on purpose when `agentpolicy stop` covers it.

The reason lies in how NVIDIA OpenShell 0.1.2 behaves. The agent runs as the same user as the sandbox's main process, so it can kill that process, and doing so puts the sandbox in Error. OpenShell 0.1.2 then answers `StopSandbox`, the call that normally ends the worker and its tools, with success, yet leaves whatever the agent started still running. A success reply would therefore not mean the agent's processes had ended, so for a sandbox in Error `agentpolicy stop` deletes it instead of stopping it.